**List Session Thread Events and Stream Session Thread Events**

List Session Thread Events and Stream Session Thread Events are the two `GET` endpoints in the Claude Managed Agents beta Sessions API for the events of a single thread. The thread stream path ends in `/{thread_id}/stream`, with no `events` segment. The session-level stream path is shaped differently and ends in `/events/stream`.

```
GET /v1/sessions/{session_id}/threads/{thread_id}/events   List Session Thread Events
GET /v1/sessions/{session_id}/threads/{thread_id}/stream   Stream Session Thread Events
GET /v1/sessions/{session_id}/events/stream                Stream Events
```